Reunion reminders from an alumni association go out through a Go service in which Claude picks who to email. A volunteer can veto any address. The developer knows the veto should stop the send but isn't sure what the function should return, since it has two return values and no message to report.

With the tool runner (beta) in the Claude API's Go SDK, the denial goes at the top of the tool's handler, before any work:

```go
if !approved(input.To) {
    return anthropic.BetaToolResultBlockParamContentUnion{}, fmt.Errorf("denied by the user: %s", input.To)
}
```

The first value is an empty content union, the type that would otherwise hold the tool's output. The second is an error explaining the denial, which goes back to Claude as a `tool_result` with `is_error: true`. Here `input.To` is the recipient, and `approved` is the service's own check. It has to be safe to call in parallel, because one turn's handlers run concurrently.